**Changes to skill and plugin security scanning**

Security scanning of skills and plugins is an organization setting, and the Compliance API records when it changes. The state before the change is given in `previous_value` and the state afterward in `current_value`; either may be true, false or null. After calling `GET /v1/compliance/activities`, open a `ClaudeOrganizationSettingsUpdated` activity and look through `updates` for the entry whose type is `claude_ai_skill_plugins_scanning_enabled`.